**Outputs of claude-code-security-review**

`findings-count` and `results-file` are the two outputs of the claude-code-security-review GitHub Action, Anthropic's action for analyzing pull request changes for security vulnerabilities with Claude Code. `findings-count` gives the total number of security findings. `results-file` gives the path to the results file, which is in JSON format.